During code review on a photo-studio scheduling product, a pull request adds browser JavaScript that takes the code returned after a studio approves the app and sends it straight to Anthropic. The author reasons that the browser already holds the code, so it may as well finish the job.

The reviewer sends it back. Linked billing, the Claude Platform OAuth feature that lets a studio pay for usage through its own Claude organization, links customers with the OAuth authorization code flow with PKCE. The browser only carries the one-time code: `auth.claude.com` redirects it back, and it delivers the code to the product's back end. The back end then performs the code exchange with `auth.claude.com` and receives the connection ID and OAuth tokens. Claude Platform OAuth is a beta whose endpoints and parameters can change, and it might not be suitable for production use.